**The auction listing went live without its vehicle history**

A used-car auction site publishes a listing as soon as Claude returns JSON that matches its schema, using structured outputs on the Claude Messages API. After the vehicle-history lookup became an async tool, whose call can keep running across turns, some listings appeared before the lookup had returned.

Structured outputs are supported with async tools, but Claude can end its turn while a call is running. A JSON response therefore isn't always the final answer.

There are two remedies. The site can give its schema a field that says whether the work has finished, so that an interim response looks like this:

```json
{"title": "2018 hatchback", "finished": false}
```

Here `finished` is the site's own field name. Alternatively, the site checks its own running calls and publishes only when none remain.